`expires_at` in the Claude Files API schedules a lifecycle change and offers no guarantee of deletion. After it passes, the content can't be retrieved through the API and is released from your storage quota. The underlying content may still be retained for a limited period for safety review before permanent deletion, and the metadata remains visible for up to 30 days. `DELETE /v1/files/{file_id}` handles two related needs: deleting a file before its scheduled expiration, and clearing an expired file's metadata immediately.